**Q: I'm going through Anthropic's financial-services repo on GitHub. What happens in the last step of the initiating-coverage skill?**

The last step is Task 5, called Report Assembly. The initiating-coverage skill belongs to the equity-research vertical plugin in the anthropics/financial-services repository, and Task 5 is its final assembly task. Its stated purpose is to "Write and assemble the comprehensive final DOCX report," which means the finished equity research report delivered as a Word document. Because it pulls together the work products of Tasks 1 through 4, it cannot be completed without them. The step-by-step instructions are in the file `references/task5-report-assembly.md` inside the skill's folder.